A bookkeeper opens Claude Cowork on Monday morning to pick up a reconciliation she started the week before, and instead of her work she gets an error saying that a process with that name is already running. She wants to know whether anything exists that addresses this particular failure.

The Claude marketplace lists a plugin called Cowork Session Fixer for this case. Its listing says that it fixes the "RPC error: process with name already running" bug in Claude Cowork. It does so by detecting orphaned session processes, meaning session processes that have been left behind, and then clearing them. To get it, she opens the listing at https://claude.com/marketplace/plugins/cowork-session-fixer and selects "Add to Claude", which opens in a new tab.